Among the headers used on raw HTTP calls to the Claude API, `anthropic-workspace-id` is the one that holds a workspace ID, a value that begins with `wrkspc_`. The Claude API requires it whenever the API key on the request is scoped to the whole organization. Admin API requests are the exception, since they refuse the header. In cURL, the line sits beside the other header lines, with the real workspace ID in place of the placeholder:

```bash
-H "anthropic-workspace-id: wrkspc_..."
```